**`docker stop` kills my Python worker before it finishes uploading memory files. Fix?**

Docker follows the stop signal with SIGKILL after 10 seconds by default. A self-hosted Managed Agents worker (beta) needs time to end an in-flight tool call and upload changed files to a memory store, so raise the limit on `docker run`. A Python worker should get 210 seconds, and other workers 60. Here `my-worker-image` stands for your own image:

```bash
# Python worker
docker run --stop-timeout 210 my-worker-image

# Other workers
docker run --stop-timeout 60 my-worker-image
```

If an orchestrator manages the containers, set its termination grace period to the same number of seconds.